**Restricting the folders people use with Claude**

An Owner who wants to narrow the set of workspace folders that people in the organization can use with Claude has a control for it. Per Anthropic's claude.com changelog, that limit is set through the admin controls for Claude Desktop in Organization settings. Claude Enterprise is the plan where Desktop settings can be managed this way, and the capability is in beta.